**Q: I figured each streamed chunk of a tool's arguments would be one whole field, but mine are cut mid-word. Is the stream corrupted?**

The stream is fine. With Messages API streaming, a tool call's input arrives in `content_block_delta` events whose `delta` has the type `input_json_delta` and a `partial_json` string. Those pieces can break anywhere, including inside a key or a value:

```json
{"type": "content_block_delta", "index": 0,
 "delta": {"type": "input_json_delta", "partial_json": "{\"project_"}}
{"type": "content_block_delta", "index": 0,
 "delta": {"type": "input_json_delta", "partial_json": "id\": \"MEG-2"}}
{"type": "content_block_delta", "index": 0,
 "delta": {"type": "input_json_delta", "partial_json": "026-0142\"}"}}
```

Here the first break splits the key `project_id` and the second splits the value `MEG-2026-0142`. Read in order, the three pieces spell `{"project_id": "MEG-2026-0142"}`.